The Entra SSO admin consent URL for the Claude Office add-in, given by the claude-for-msft-365-install plugin, is:

```
https://login.microsoftonline.com/organizations/adminconsent?client_id=c2995f31-11e7-4882-b7a7-ef9def0a0266&redirect_uri=https://pivot.claude.ai/auth/callback
```

Every customer uses this same address, and no substitution is needed. The `/organizations/` part of the path resolves the tenant from whoever signs in. The URL is relevant only when the add-in's manifest sets `entra_sso=1`, and it is meant to be opened by a Global Admin of the tenant.